**`parametric_check`**

`parametric_check` is an optional header object in the variant manifest of Anthropic's claude-for-manufacturing plugin, with the fields `ran`, `driving_parameters`, `requested_not_driving` and `external_references_present`. The contract calls a real production model not being properly parametric the single biggest practical risk in `design-space-explore`, so the check must run before generation, not after.

```yaml
parametric_check:
  ran: true
  driving_parameters: ["wall_thickness", "rib_count", "fillet_radius"]
  requested_not_driving: ["hole_pattern"]
  external_references_present: true
```